**Q: An MCP server won't connect in Claude Desktop on third-party (3P). Which log file do I open?**

Open `mcp.log` or `mcp-server-<name>.log`, which record MCP connection events. The logs directory of Claude Desktop on 3P splits events by kind:

- `main.log`: application and configuration-validation events
- `ssh.log`: SSH connection events
- `cowork_vm_node.log`: sandbox VM activity
- `claude.ai-web.log`: renderer events
- `mcp.log` and `mcp-server-<name>.log`: MCP connection events

If you suspect the configuration itself, check `main.log` too, since configuration-validation events go there. The directory is `~/Library/Logs/Claude-3p/` on macOS, and it's under the application-data directory on Windows and Linux.